An eval whose expected outcomes get edited to match current behavior ends up endorsing the system's bugs. To prevent that, Claude does not rewrite an expected outcome it doubts; it raises the item at the post-baseline check-in, shows what the system did in its place, and leaves the decision to the person. Faulty checks are handled differently, and Claude repairs them right away, since later edits to the eval would void the earlier numbers. Both rules apply while reading each failing task in the baseline step of Anthropic's single-agent-loop-kit skill.